**Learning when another Claude Code session goes idle**

One Claude Code session can find out when a second session on the same machine next becomes idle without polling it. The first session opts in by making a request, and the other replies with a single notice at its next idle moment; the request is one-shot. Released for macOS and Linux in version 2.1.236, this capability is `notify_when_idle`, part of cross-session `SendMessage`.